Deploying with an empty role name is safe in the first pass of the Long-Horizon Coding Agent demo's two-pass CDK deployment:

```bash
make deploy-infra AGENTCORE_ROLE_NAME=""
```

At that point the AgentCore execution role does not exist on a fresh AWS account, so no policies can be attached to it. The stack copes because all of its policy attachment code is gated on `if (agentCoreRoleName)`. According to the demo's `LEARNINGS.md`, that check lives in `infrastructure/lib/claude-code-stack.ts`.